**Q: How do I make Claude Code start with an identical setup on all our CI runners?**

Use the `--bare` flag. It turns off auto-discovery of hooks, skills, plugins, MCP servers and the CLAUDE.md file, so every machine begins from the same setup. Startup is faster too.

What remains is Claude with the Bash, file read and file edit tools. Anything else comes from what you pass explicitly with a flag such as `--settings` or `--mcp-config`.

Authentication needs attention first: bare mode does not use your subscription login, so `ANTHROPIC_API_KEY` has to be set before the run.

```bash
claude -p "summarize the changes in this diff" --bare
```

The `-p` flag here runs Claude Code as a one-shot, non-interactive command.